**The workflow run ended but my agent never reported back. Why?**

*I figured the agent always summarizes once a run is done. Using Claude Managed Agents.*

Usually it gets a turn to read how the run ended, but not always right away. In Claude Managed Agents (beta), after `workflow_run.status_ended` closes a workflow run (the execution of the agent's multi-agent program), the timing depends on the session:

- At the budget, or while the primary thread waits on your client, the turn comes later.
- After an interrupt, it might not come. Send a `user.message`, or read the event's `result` yourself.
- After an archive or termination, it doesn't come.

With async tools, the agent can read how a run ended while a call is still waiting on your client.